An agent, in Claude Managed Agents (beta), is a definition made of five things: the model, the system prompt, tools, MCP servers and skills. It is created once and has an ID. Sessions, which are the running instances that carry out specific tasks, reference the agent by that ID, so a single agent definition serves many sessions. Creating the agent is the first step of the Managed Agents workflow.